**Are per-request edits safe on a model without preserved thinking?**

On the Claude API, yes: omitting `role: "system"` messages and adjusting the top-level system prompt and tools for a model without preserved thinking does no harm. The edits must not carry over, though. Back on a Claude model that accepts system messages, resend the complete stored history with the original system prompt and tools, or risk a 400 error. Both outcomes come from the prefix check, which rejects changed earlier content but skips models without preserved thinking and their blocks.